Wedding planners using a scheduling assistant see a main agent and a venue-scouting subagent side by side. The developer, working with Claude Managed Agents, wants a smoke-test shell script that shows either one's text arriving gradually, but the shell trips over the square brackets in the URL.

Live previews, which deliver assistant text during generation, are turned on with `event_deltas[]`, and both stream endpoints take that parameter: the session-level stream and each session thread's own stream. Bare `[]` is a glob pattern in a shell, so the script must quote the URL or percent-encode the brackets as `%5B%5D`:

```
GET /v1/sessions/{id}/events/stream?event_deltas%5B%5D=agent.message
GET /v1/sessions/{sid}/threads/{tid}/stream?event_deltas%5B%5D=agent.message
```

The first line previews the primary thread, and the second previews the subagent's thread. Thread endpoints are beta-gated, so a request without the managed-agents beta header gets a 404.